Every Monday, an account lead at a small agency pastes campaign numbers into slides for her client, and by Wednesday the client is asking for fresher figures. She would rather hand over a view that is live than another static deck.

Supermetrics Marketing Analytics, a plugin in the Claude marketplace, addresses this. Its listing says users can "Share Claude-generated live dashboards." In other words, according to the listing, Claude generates the dashboard, the dashboard is live, and the user can share it. Two of the plugin's tools have dashboards in their names: `manage_dashboards` and `get_dashboards`. To begin, the account lead adds the plugin to Claude through the "Add to Claude" button on its marketplace page.